**Code review: a "top callers" report on the Usage and Cost Analytics API**

A teammate submitted this Python SDK script, which calls Claude Platform's beta Usage and Cost Analytics API to find who made the most requests during the third quarter of 2026:

```python
rows = client.beta.organization.analytics.usage.list(
    starting_at="2026-07-01T00:00:00Z",
    ending_at="2026-10-01T00:00:00Z",
    group_by=["actor"],
)
```

**Comment 1: the range is too long.** One request may cover 31 days at most, so a quarter has to be fetched as several requests, for example one per month. Dropping `ending_at` would not widen the window, because it defaults to the earlier of the current time and 31 days after `starting_at`. If this report later groups by claude.ai project or project tag, separate limits apply to the range, the time bucket, and `ending_at`.

**Comment 2: the ranking metric is wrong.** With `order_by` omitted, the usage endpoint sorts by `total_tokens`. The question is about request counts, so set `order_by="requests"`. The other accepted values are `output_tokens`, `uncached_input_tokens`, and `time`.

**Comment 3: the grouping is right.** The `actor` dimension is the identity a request is attributed to, such as a user, a service account, or an API key.

The revised call for September:

```python
client = anthropic.Anthropic()

rows = client.beta.organization.analytics.usage.list(
    starting_at="2026-09-01T00:00:00Z",
    ending_at="2026-10-01T00:00:00Z",
    group_by=["actor"],
    order_by="requests",
    limit=25,
)

for row in rows:
    print(f"{row.group.actor}: {row.usage.requests}")
```

The SDK fetches further pages while the loop runs, so `limit=25` sets the page size and does not stop the output at 25 actors.